"Make your website self-optimizing. Grow revenue." is the tagline of a marketing plugin offered in the Claude marketplace. Under that line, the listing claims that the product turns a user's website into a growth engine, and it classifies the product as an AI marketing platform. The plugin is Ploy, which a user adds to Claude and begins using after connecting a Ploy account.